Confirming that a security patch is comprehensive takes an attacker's point of view. One way to get it is to bring in a new discovery agent, meaning a model tasked with finding vulnerabilities, and have it probe the fix as an adversary would, ahead of release. Anthropic names this step an adversarial check and places it before shipping in its guide "Using LLMs to secure source code."